**Q: Developers have filed two tickets since we applied the HIPAA configuration: `/bug` is gone, and Claude says it can't publish an artifact. Are these faults in our deployment?**

Neither is a fault. Both are expected behavior in Claude Code in the terminal once the HIPAA configuration, unified or earlier, is applied to a Claude Enterprise organization.

Feedback submission is off, which is why `/bug` is unavailable. The same applies to `/feedback`, so developers can't use that command as a substitute. Separately, artifact publishing is off, and for that reason Claude can't publish an artifact when a developer asks it to. You can answer both tickets by pointing to the configuration.